From a shell script or any plain HTTP client, putting a Claude Managed Agents (beta) agent on a cron schedule takes one request. Its headers are `x-api-key` with the API key, `anthropic-version: 2026-10-21`, `anthropic-beta: managed-agents-2026-04-01` and `content-type: application/json`. Its body is JSON like the following, with real IDs in place of the placeholders:

```json
{
  "name": "Hourly monitor",
  "agent": "$AGENT_ID",
  "environment_id": "$ENVIRONMENT_ID",
  "async_tools": {"type": "enabled"},
  "initial_events": [
    {"type": "user.message", "content": [{"type": "text", "text": "Run the hourly monitor."}]}
  ],
  "schedule": {
    "type": "cron",
    "expression": "0 * * * *",
    "timezone": "America/New_York"
  }
}
```

The request is sent as a POST to `https://api.anthropic.com/v1/deployments`.